**Q: Does every dropped thinking block on the Claude API mean my code mangled the history?**

It doesn't. Check the `reason` on the entry in `input_transformations`, the response field that reports preserved-thinking results under the beta header `thinking-binding-controls-2026-08-01`. Three values explain the cause:

- `prefix_binding_mismatch`: your conversation history changed before the block. This is the one to trace to an edit in your harness.
- `model_binding_mismatch`: the conversation switched to a model that cannot read the block. It is not a bug in your code.
- `organization_binding_mismatch`: the block came from Claude Fable 5.2, Claude Mythos 5.2, Opus 5.6, Sonnet 5.5+ or Claude Haiku 5.5 and was sent by another account.

Group your drops by reason before you start looking for history edits.